Any Claude plan is enough for U.S. users who want to work on their books in Claude, although the QuickBooks plan they hold determines some of the features. Setup has two steps: installing from the Claude Marketplace, then linking a current QuickBooks account or opening a new one. The plugin to install is Intuit QuickBooks in Claude.